# Three stop rules in one Python module

A Python client for the Claude Compliance API needs separate loops for its endpoint families. Below, `fetch` is the client's own function: it sends the request with the given query parameters and returns the parsed JSON body.

```python
def walk_sessions(fetch, params):
    while True:
        body = fetch(params)
        yield body
        if body["next_page"] is None:
            return
        params = {**params, "page": body["next_page"]}

def walk_directory(fetch, params):
    while True:
        body = fetch(params)
        yield body
        if not body["has_more"]:
            return
        params = {**params, "page": body["next_page"]}

def walk_by_id(fetch, params, cursor_param, cursor_field):
    while True:
        body = fetch(params)
        yield body
        if not body["has_more"]:
            return
        params = {**params, cursor_param: body[cursor_field]}
```

`walk_sessions` serves local sessions, remote sessions and session messages. Their responses contain no `has_more`, so the loop ends on a `null` `next_page`.

`walk_directory` serves organizations, users, roles, role permissions, groups, group members, projects and project attachments. These pass the same kind of opaque `page` token but finish when `has_more` is `false`. A malformed token draws a 400 `invalid_request_error` with endpoint-specific wording.

`walk_by_id` serves the Activity Feed and the chat and chat message endpoints. Here `cursor_param` is `after_id` or `before_id`, and `cursor_field` is `first_id` or `last_id`. The value is copied from the preceding page, never built from an object's ID. A bad cursor is a 400 `invalid_request_error` in both places, reported differently. The Activity Feed echoes a value that is neither a cursor it issued nor a well-formed activity ID (`Invalid activity_id format: 'activity_invalid123'`). The chat endpoints name the parameter they could not decode (`Invalid pagination cursor for 'after_id'`).